Sending a notice such as "Please return to the main room in 2 minutes" during a Zoom breakout session is done by putting the text in a `message` parameter and calling `ZoomMtg.BreakoutRoom.broadcast` in the Zoom Web SDK:

```javascript
ZoomMtg.BreakoutRoom.broadcast({
  message: 'Please return to the main room in 2 minutes',
  success: (response) => console.log('Broadcast sent:', response),
  error: (error) => console.error('Error:', error)
});
```

Shutting the rooms is a separate operation, handled by `ZoomMtg.BreakoutRoom.closeBreakoutRooms` with its own `success` and `error` callbacks. The Zoom plugin for Claude, in Anthropic's knowledge-work-plugins repository, covers both calls in its Breakout Rooms reference.